Cache writes are the upfront cost of prompt caching on Claude Platform. Writing tool definitions to the cache is priced with a 25 percent markup over base input pricing. The markup pays back on the second request that hits the cache. For a high-volume agent, a reasonable starting point is to enable caching on tool definitions from the start. The price of reading from the cache differs by model.